# Briefing: Using the Zoom Plugin's Revenue Accelerator Inventory

**What the file is.** The GitHub repository anthropics/knowledge-work-plugins hosts a partner-built Claude plugin for Zoom. Its rest-api skill contains `revenue-accelerator.md`, which catalogues the endpoints of the Zoom Revenue Accelerator API and mirrors Zoom's official API Hub OpenAPI document for that product area. Each entry gives a method, an endpoint path, a summary and an operation ID.

**What to use it for.** Endpoint discovery and inventory are its stated purpose. The methods and paths it lists are generated from the `paths` object of the official Zoom API Hub, which makes it the place in the skill to confirm a path name.

**What the examples folder is for.** The file directs readers to `../examples/` for orchestration patterns. It also states that the folder should not be treated as the canonical source of path names.

**What must be checked elsewhere.** Scopes are set operation by operation and often have granular names. The file tells developers to check the API Hub operation page for the exact scopes before implementation.

**A short illustration.** A developer who needs an account's indicators settings would find two entries under the Accounts tag. GET `/iq/settings/indicators` (`accountSettingsIndicatorsDeprecated`) is labelled deprecated, while GET `/zra/settings/indicators` (`accountIndicatorsSettings`) has no such label. The developer would take the `/zra/` path from the inventory, open the API Hub page for that operation to read its scopes, and consult `../examples/` only for orchestration patterns.